Reviewing a pull request for a travel-itinerary builder, a lead engineer finds two different functions for disconnecting an agency's billing and asks which to keep.

Linked billing, part of the Claude Platform OAuth beta, has two back-end routes for unlinking a customer.

A **revocation request** goes to `auth.claude.com`, uses your app's client authentication, and needs no beta header. It can end one connection, by `connection_id`, or every connection of your app on a user profile, by `user_profile_id`.

The **unlink endpoint**, `POST /v1/user_profiles/{id}/unlink`, goes to `api.anthropic.com`, authenticates as your operator service account, and needs the beta header `user-profiles-search-2026-08-30`. It always ends every connection of your app on the profile.

If the itinerary builder ever needs to end a single connection, only the revocation request does that. For ending all of them, either route works, and the credential differs.